# Troubleshooting tasks built on MCP proposal SEP-1686

These entries cover implementations of SEP-1686 (Tasks, created 2025-10-20), the Model Context Protocol proposal preserved as a historical record of the experimental tasks feature in the `2025-11-25` specification. A requestor sends a task-augmented request, and a receiver executes it.

**The first `tasks/get` fails with `-32602` right after the request is sent.** The poll may have arrived before the receiver created the task. Start polling after `notifications/tasks/created`, which the receiver sends on creation to announce that the task is ready and to remove this race.

**The creation notification seems to have no task ID.** Its params are empty apart from `_meta`, and the ID sits under the related-task key:

```json
{
  "jsonrpc": "2.0",
  "method": "notifications/tasks/created",
  "params": {
    "_meta": {
      "modelcontextprotocol.io/related-task": {
        "taskId": "786512e2-9e0d-44bd-8f29-789f320fe840"
      }
    }
  }
}
```

**`tasks/list` rejects a cursor.** An invalid or nonexistent cursor also produces `-32602`. Check whether the requestor decoded or edited the value. Cursors MUST be handled as opaque tokens, never parsed and never modified.

**A task answers `tasks/get` but appears on no page of `tasks/list`.** If every page has been read, the receiver is at fault. Whatever a requestor can fetch with `tasks/get` MUST also be reachable by that same requestor through `tasks/list`.

**The status is `failed`.** SEP-1686 defines this status as an error in the task lifecycle itself, unrelated to the logic of the associated request.

**The status is `unknown` and never changes.** Further polling will not help. This is a terminal fallback for unexpected error conditions, used when the receiver cannot determine the actual state of the task.